**Decision Guide: Choosing a Command or Skill in the Ankra Plugin**

The Ankra plugin for Claude supplies agent skills for clusters, stacks and Helm addons, GitOps, CI/CD, secrets, observability, security and troubleshooting. It also supplies slash commands, among them ones to stand up a cluster, ship a service and triage a failure. This guide matches five operating situations to the part of the plugin that addresses each.

**Something is failing.** Use `/ankra-triage`. The failing thing can be a workload, a deployment or an Ankra operation. The command investigates it and proposes a fix.

**Nothing is broken, but the organisation's security needs checking.** Use `/ankra-harden`. Its security pass runs over an Ankra organisation and looks at four things: tokens, access grants, secrets and image findings.

**An application needs a service that the platform already has.** Use `/ankra-connect-app`. It attaches the application to an existing platform service together with that service's secrets. LiteLLM, Harbor, a database and an internal API are the examples given in the marketplace listing.

**A cluster stack works well and should be reused.** Use `/ankra-profile`. It records the working stack as a stack profile, a reusable and parameterised form of that stack intended for the fleet.

**A stack holds state that must be recoverable.** Use the `ankra-backups` skill. It protects stateful stacks into a backup vault and restores from that vault. The skill works with `ankra backup vaults`, the S3-compatible buckets through which cluster backups and migration data pass.

Four of these five choices are slash commands; backup and restore is the one handled here by a skill.